**Which version of the Claude desktop app do I need for Claude Opus 5.5? I'm still on the build from September 18.**

Support for Claude Opus 5.5 was added in Claude Desktop v2.2553.13, released on 2026-09-21. It was a general change to the app, and that release bundled Claude Code version 2.1.280. The build from 2026-09-18 is v2.2553.1, which bundled Claude Code 2.1.275 and came before the Opus 5.5 addition, so you need to update. Read the version number carefully, since v2.2553.1 and v2.2553.13 look alike but are different releases. Claude Sonnet 5.5 arrived separately, in v2.9939.4 on 2026-09-27.